Tomás has just taken over IT at an architecture studio. He needs to control how staff log in to an outside service from Claude Desktop, and he can't find where those settings live.

They are the OAuth settings of Claude Desktop's managed MCP servers, the servers that administrators add for the organization. Tomás opens the Enterprise Admin Console (claude.ai → **Organization settings**) and goes to the **Connectors** page under **Desktop 3P**. Each remote entry under **Managed MCP servers** has its own **OAuth** menu.

The same settings exist in two other places. Claude Desktop's in-app configuration window has the same fields. If the studio delivers its configuration by MDM (device management) or a bootstrap server, the fields are the `oauth` keys of a `managedMcpServers` entry.